**Where does commerce-agents resolve the manifest for Managed Agents, and what runs that code?**

The module is `manifest.py`, in the `commerce_common` package of Anthropic's GitHub repository anthropics/commerce-agents. It resolves a Managed Agents manifest, and it is run by the script `scripts/deploy_managed_agent.sh`. Managed Agents is one of three places where the repository's shopping agent and merchant agent run, the other two being the Messages API and the Claude Agent SDK. If you are tracing what the deploy script does with a manifest, `manifest.py` is the file to open.